**Q: I tried to turn off the Compliance API and got a 400 back. My JSON looks fine. What's blocking it?**

Look at `error.details.error_code` in the response body. If it reads `compliance_api_in_use`, your organization has a feature that requires the Compliance API, and the request was refused for that reason. The error message says which feature it is, so read it before changing your payload.

This refusal belongs to the Claude API's beta Update Compliance Settings endpoint, `POST /v1/organizations/compliance_settings`. It can occur when `state` is set to `disabled` and the request would actually turn the Compliance API off. If `state` is already `disabled`, the same request succeeds and changes nothing.